How many panels does this roof need? A solar installer's mobile app sends the household's usage figures to Claude Opus 5.6 at `low` effort and asks for nothing but the count, which fills a field on the estimate screen. Spot checks turn up an occasional wrong figure.

When asked for only a number at `low` or `medium` effort, Claude Opus 5.6 occasionally skips steps and miscalculates. An application that relies on such answers can add this text to its system prompt:

```text
Before you give a number, work the calculation out step by step, in your thinking or with a tool, even when the user asks for the number only.
```

The working happens in the model's thinking or in a tool, so the app can keep requesting a bare number. In Anthropic's testing, this text significantly reduced errors, and output tokens rose by a very small amount.